**Q: I heard you can look up Turo cars without leaving Claude. Is that actually a thing?**

Yes. Turo has a listing in the Claude marketplace on claude.com, where it appears as a plugin with the short description "Search Turo car rentals." The plugin lets you search Turo's inventory from within Claude, and that inventory is made up of cars offered by Turo's community of hosts. Turo's listing describes the goal as finding "any car you want, wherever you want it, from a vibrant community of trusted hosts." The marketplace page carries an "Add to Claude" button for the plugin.